**The Kemory component of the Kemory Plugin**

Kemory is the name of a component included in the Kemory Plugin, a Claude marketplace plugin for persistent cross-session memory. The plugin's listing marks this component with the words "Runs on your computer," so it runs on the user's own machine. It is listed among the plugin's contents together with two skills, two commands and six hooks.